**Deciding which accounts to hand over**

Nadia is planning a move and wants Claude to compare quotes on two moving companies' sites. An import prompt lists every site she uses, her bank and clinic included, all preselected.

She is setting up the built-in browser in Claude Desktop, where signed-in accounts remain available to Claude for future tasks. Three habits protect her sensitive information:

1. Import cookies only for sites the task requires, so she clears everything except the movers.
2. Pay the deposit, and handle banking and medical accounts, herself in her own browser.
3. After signing in to a site that Claude shouldn't use again, open the panel's **⋮** menu and select **Clear browsing data**.

Clearing signs her out of her sites, and it may sign out the browser in Claude Code too.